The event type `session.error` carries the errors that a Claude Managed Agents (beta) session reports, so a session's events are worth checking whenever its agent misbehaves. In the Claude Console, Developers and Admins can open the session viewer and go to the Inspector's **Events** tab, which lists every raw event on the current thread in the order the server sent it. Selecting an event there displays its JSON, which lets you read a `session.error` event in full.